Fetching all pages of an Anthropic organization's members is requested at different points in Go and in C#. Go chooses it in the method name: `.ListAutoPaging(ctx, params)` returns a value that is advanced with `.Next()` and read with `.Current()`. C# chooses it afterwards, first calling `.List(new() { Limit = 10 })` and then looping over the resulting page with `await foreach (var u in page.Paginate())`. Each of these Claude Admin API calls hangs off the same capitalized path, `client.Beta.Organization.Users`.